**How wide a date range one Claude for Government analytics request covers**

A single request spans 31 days at most and can't begin before July 1, 2026, or over 365 days in the past. The end is exclusive: `2026-11-01T00:00:00Z` closes the range after October 31. With no end given, the range stops at the earlier of now or 31 days past the start, though splitting rows by day or hour with `time_bucket_width` makes the end mandatory. In the Analytics API (beta), the end is `ending_at`, and the always-required start is `starting_at`, written as an RFC 3339 timestamp with a UTC offset.